Mid-conversation system messages, the Claude feature for appending a `role: "system"` message partway through `messages`, are stable on the Claude API, Amazon Bedrock, Claude Platform on AWS, Claude Models on Google Cloud (both Anthropic managed and Google managed) and Microsoft Foundry. One platform carries a restriction. On Amazon Bedrock's bedrock-runtime, the feature is stable but available through InvokeModel only, and it does not work through Converse.